Marcus, a platform engineer, has a telemetry collector running behind a bearer token and wants Claude Cowork activity to arrive there before the afternoon standup. His company is on an Enterprise plan.

OpenTelemetry monitoring for Claude Cowork, available on Team and Enterprise plans, does this, and an admin sets it up in five steps:

1. Open **Organization settings > Cowork**.
2. Fill in the **OTLP endpoint**, which is the URL of the OpenTelemetry collector.
3. Choose the **OTLP protocol** the collector uses, either HTTP/JSON or HTTP/protobuf.
4. Add the **OTLP headers** needed to authenticate, in this case the bearer token.
5. Save.

Marcus can check the collector straight away, because events start flowing immediately after the save. Authentication headers, including his token, are encrypted at rest on Anthropic servers.